The `vault_ids` argument of `client.beta.sessions.create` (Python SDK) tells a new Claude Managed Agents session (beta) which vaults to draw on. Each vault is a collection of third-party credentials for an end user, referenced by ID. The argument is a list, and when several listed vaults contain a matching credential, the session uses the first vault with a match.

```python
session = client.beta.sessions.create(
    agent=agent.id,
    environment_id=environment.id,
    vault_ids=[vault.id],
    title="Alice's Slack digest",
)
```